# Self-test: matching a need to Anthropic's thinking examples

These questions cover two Anthropic examples for thinking on Claude Platform. Thinking is Claude's reasoning before an answer, returned in thinking blocks whose text is a summary.

**1. A math-help site wants visitors to follow Claude's reasoning while the reply is still being generated. What should it display, and in what order?**

It should display the thinking summary as it arrives, then the answer. "Streaming thinking summaries" is the example that covers this.

**2. What do you build in "Build an agent that thinks across tool calls"?**

The sample project is a small inventory agent. It reasons between its tool calls, and it keeps that reasoning from one turn to the next.

**3. A colleague says the two examples are interchangeable. Is that right?**

No, they solve separate problems. The streaming example is about presentation: thinking appears as it arrives, ahead of the answer. The agent example is about a tool-using agent whose reasoning spans calls and turns.

**4. A background job calls tools in a loop and shows nothing to users. Which example fits, and what must the code do?**

The inventory agent example fits. The code must store thinking blocks and send them back during the tool loop.

**5. The math-help site uses Claude Fable 5.2 (`claude-fable-5-2`). Will there be a summary on each turn?**

That is not guaranteed. With adaptive thinking, Claude determines per request whether to think. Claude Fable 5.2 thinks before almost every reply at `high` effort and higher, where effort sets how many tokens Claude spends on the whole response.